**ZSky: an image-finishing plugin for Claude**

ZSky is a plugin listed on the Claude marketplace at claude.com/marketplace/plugins/zsky. Its purpose is narrow: it finishes images that the user already has, and it does that work inside Claude. "Finishing" here means taking an existing picture and turning it into a file that is ready for a specific use, such as a thumbnail, a cover or an advertisement.

One example from ZSky's listing is the YouTube thumbnail or cover. The user supplies an image, and the plugin, by the listing's account, produces the thumbnail or cover with a headline that is correctly spelled. The picture itself comes from the user. ZSky generates no images, video or audio, and it writes no prompts, so the starting material always has to exist before the plugin is used.

The listing also describes where the work takes place. It states that "Everything runs on your machine, on files you provide." Each job therefore begins with a file the user hands over and is processed on the user's own computer, according to that description.